**If I don't configure any settings in the Claude Agent SDK, does my agent start blank?**

*I'm new to this. I call `query()` with only a prompt and no options. Will it ignore the Claude Code settings on my machine?*

No, it picks them up. The Claude Agent SDK has an option called `settingSources` (spelled `setting_sources` in Python) that decides which settings are read from the filesystem. When you leave it out of a `query()` call, the SDK loads the user, project, and local filesystem settings, which is the same behavior as the Claude Code CLI. So this TypeScript call reads all three:

```typescript
import { query } from "@anthropic-ai/claude-agent-sdk";

const result = query({ prompt: "Hello" });
```